**Can I tell from the error response whether a Claude model ID is fake or whether my org just isn't allowed to use it? I'd like to show different messages in our internal tool.**

The response doesn't let you distinguish them. For a nonexistent model and for a real model that your organization cannot use, the Claude API sends back the same thing: a 404 `not_found_error` whose message begins with `model: <id>`. The API does not disclose a model's existence to callers who cannot use that model.

Write one message for your tool that covers both possibilities. You can point users to `GET /v1/models`, which shows the models your organization is able to use.